The CTO of a prosthetics fitting app wants to skip to the final acceptance in the Claude Console, since a lawyer reviewed a copy of Anthropic's health-data contract that someone forwarded months ago. The later steps stay locked.

This is how the self-serve flow for HIPAA readiness, the Claude API arrangement for protected health information, is designed. There are two documents to download: the Business Associate Agreement (BAA) and the HIPAA Implementation Guide. Each step becomes available only after the prior document is downloaded.

The forwarded copy is not what counts, because enablement is bound to the exact BAA version downloaded in the flow. That file is the one the lawyer should read. Whoever accepts must be an authorized legal representative of the organization, so the CTO should confirm having that authority. The result is permanent, and an administrator can't disable it.